**Can I leave `description` blank in my Skill's frontmatter for now, or maybe drop in an `<example>` block as a placeholder?**

Neither is allowed for a custom Skill uploaded to the Claude API. The `description` field in the YAML frontmatter of `SKILL.md` must be non-empty, and XML tags are prohibited in it, which excludes `<example>` and any similar markup.

There is also an upper bound of 1,024 characters. One plain sentence satisfies all three rules:

```yaml
---
name: sales-summary
description: Summarizes sales data into a short report.
---
```